A pull request on a drone-survey mapping service adds a single line that forwards `ANTHROPIC_ENVIRONMENT_KEY` into each agent container. The author's note says that the worker's error message asked for exactly that key. The service runs Claude Managed Agents in a self-hosted environment and starts one container per session.

The reviewer should reject the change, because the environment key would let that container reach all sessions in the environment. The error calls for two checks:

1. **The version in the image.** Working on the per-session secret alone takes `ant` CLI 1.32.0, Python SDK 1.5.0, TypeScript SDK 0.125.0 or Go SDK 1.72.0, or later.
2. **The secret.** `ANTHROPIC_WORK_SECRET` must reach the container with the value of the work item's `secret`. Under `ant beta:worker poll --on-work`, the CLI does not set it, and the launch script has to pass it in.

Neither check should print the secret to a log.